**The rules in `diagnostics.md` and the support-desk eval**

`diagnostics.md` is the prompt of the diagnostics subagent in the support-desk example of the single-agent-loop-kit, an Anthropic repository. Lines 3 to 5 hold rules that WARN log lines are informational, that the result is five sentences, and that log lines are not pasted in. The as-tool plan dated 2026-10-09 found that nothing in the eval graded these rules directly. Tasks t09 and t12 passed as long as the error code E42 and the fix were in the reply.